The `client_credentials` grant, OAuth's machine-to-machine flow, isn't supported by Claude's OAuth client for remote MCP servers. The alternative is Anthropic-held client credentials, which is consent-gated. That alternative is the authentication type `oauth_anthropic_creds`, and the developer sets it up by entering the client in the developer portal. The missing grant affects claude.ai, Claude Desktop, Claude mobile, Claude Code, and Cowork equally.